**Q: I teach a big lecture course and I'm always behind on feedback. Has a Praxis AI digital twin helped anyone in that spot?**

Anthropic's case study on Praxis AI describes a similar case at Clemson University. A bioinformatics professor there struggled to provide timely feedback to his 125 students. He then implemented his digital twin, a Claude-powered virtual teaching assistant built by Praxis that gives students personalized support around the clock. After that, according to the case study, student engagement soared and average grades rose significantly. Clemson is one of Praxis's partner institutions.